**Finding out why Claude did something in the Code tab**

If Claude took an action in a Claude Desktop Code tab session and you need to work out why, switch the chat transcript to the view mode meant for that kind of debugging, **Verbose**. A different goal is reading along with Claude's reasoning without expanding each tool call. That purpose is served by the **Thinking** view mode, which joins the menu once the session contains some of Claude's thinking.